Proposed audience boundaries for a Bluesky reply, thread or quote post can be reviewed before a person publishes, with currently observed controls kept distinct from preferences. Automations.app provides this review as one of the instruction-only skills in its Claude marketplace plugin Bluesky Posts Skills, where publishing remains with the human. The skill's identifier is `bluesky-conversation-boundary-review`.